# Handover note for the next owner of our EFS storage

You are inheriting an Amazon S3 bucket that serves as customer-owned storage for Enterprise Frontier Safeguards (EFS), a beta feature. CloudFormation created the IAM roles that give Anthropic access. If you're asked to wind the bucket down, know these points first.

**Find out how much should stop.** For Transcripts and Safety Cases alone, select **Not copied to your storage** under **Safety Case and Transcript storage** in the Claude Console. Stop there if Sealed Safety Data still flows to the bucket: leave the storage destination and Anthropic's access in place.

**Taking the bucket off fully** happens per workspace. Open the workspace's Data retention page, pick a card other than **Enterprise Frontier Safeguards**, and save. Picking **Anthropic managed** switches Anthropic Human Review back on by default.

**The platform decides the ending.** With no workspaces left, the bucket shows as **Draining**. On Claude Platform on AWS it stays that way, so plan to keep the bucket and Anthropic's access. Elsewhere, delete the storage destination. Remove access only once that delete finishes or the Anthropic account team tells you to.

**Treat the stack deletion as hard to reverse.** Deleting the stack removes access and keeps the bucket and its key. Its name is in the deploy command: `anthropic-storage-<RoleDigest>`, or `anthropic-storage-<organization ID>` with fixed role names. Deploying the template a second time won't bring Anthropic's access back, so contact the account team before selecting the bucket for a workspace again.

**The bucket won't be empty.** Existing Transcripts and Safety Cases wait for the bucket's lifecycle rules to expire them, and Sealed Safety Data stays until you delete it.